Slash commands never stick in Ingrid's memory. She is a product designer who has been handed a non-disclosure agreement (NDA) by a new client, and she would like to ask about it in ordinary words.

The LegalZoom plugin for Claude allows that. Besides its `/review-contract` command, which produces an AI-driven risk assessment of a contract, the plugin accepts plain questions. Its marketplace listing gives two examples: "Review this NDA for red flags" and "What are the liability risks in this agreement?" The first suits Ingrid's document exactly, and the second would serve her if liability were the one topic she cared about. Whichever way she asks, the listing states that all AI-generated analysis includes confidence scores and clear disclaimers that it does not constitute legal advice.